Two opposite reporting errors in Claude API latency optimization, "hiding what wasn't tried" and padding, have one remedy. The first error leaves untried options unmentioned. The second fills the list with options that don't matter to the choice at hand. A report avoids both by staying short, covering the handful of things that bear on the decision, and stating plainly which of them are untested. If streaming is relevant to a workload but was never timed, the report includes it and marks it untested. An option with no bearing on the decision is left off.